An insurance-claims triage tool reaches Claude through Amazon Bedrock. Its developer wrote an upgrade script from examples found elsewhere, and the script stripped the prefix from every model name. She also can't tell which suggested changes apply to her platform.

The `claude-api` skill's `migrate` subcommand handles cloud differences as part of moving code to a newer Claude model. It detects the cloud platform that the code targets and preserves that platform's model ID format, so the `anthropic.` prefix on Amazon Bedrock stays in place. It also skips changes for features that are unavailable on partner-operated platforms.

She discards the script and runs this in Claude Code, where the skill is bundled:

```text
/claude-api migrate this project to the latest Claude Opus model
```